A marketing designer at a large firm wanted to speak her request aloud and find a symbol for a slide, as a freelancer friend does with Claude in Office. Neither option was there for her, so she filed a ticket.

Nothing was broken. Her firm manages Claude for M365 from the Enterprise Admin Console, and dictation and icon search are not available to members of such a deployment, even though they sign in with a Claude account. She has to type her request instead.

The help desk added two related points that hold for these members. Files that they attach are not uploaded to Anthropic. The add-in also does not send their diagnostic traces to `api.anthropic.com`, which it can do for other users with a Claude account sign-in under certain conditions.